**Q: I'm new to hosting agents. The Kubernetes tier of the Claude Agent SDK hosting cookbook restricts where agent pods can connect. Why go to that trouble?**

The agent runs code that the model decides to run, so a prompt injection, meaning planted text that steers the agent, could try to contact an outside host. Tier 3 of the cookbook in anthropics/claude-cookbooks gives every session its own pod and pairs two controls. A NetworkPolicy blocks outbound traffic except to the egress proxy (port 443) and DNS (port 53), and the egress proxy forwards requests to `api.anthropic.com`. Together they keep a prompt-injected agent from reaching arbitrary hosts. That holds only if the cluster's CNI, its container networking plugin, enforces NetworkPolicy.